**Installing both a connector and its plugin**

A user who adds a developer's connector from the Claude directory and also installs that developer's plugin doesn't end up with the tools twice. Claude sees a single set, because the two lead to one server. The mechanism is the plugin's connector entry, which identifies the remote MCP server by URL, the same server that the directory connector uses.